Paused is the state that a self-hosted Claude Managed Agents server gives a scheduled deployment when one of its dependencies is archived or missing. An environment and a vault are examples of such dependencies. A blocked MCP server host triggers the same pause. To see what went wrong, check the scheduled deployment's runs for the error. The person who created the deployment then fixes that error and unpauses the deployment.